**Q: I'm new to Claude Code telemetry. My team wrote some hooks, and our older safety events show both `"hook"` and `"hook_review"`. Why two values?**

They mark different things a hook did. On the OpenTelemetry event `claude_code.safety_event`, the category `"hook"` marks a hook such as `PreToolUse` or `PermissionRequest`, with detail in `hook_event` and `reason_code` (for example `"hook:PreToolUse"`).

`"hook_review"` means a hook blocked the call's result or the end of a turn. Its detail is in `hook_event`, which on these events is `"post_tool_use"`, `"post_tool_use_failure"`, `"stop"`, or `"subagent_stop"`. The `decision` value `"sent_back"` is used when a hook blocked a result or turn end.

These details cover Claude Code v2.1.307 through v2.1.311. From v2.1.312, the event isn't sent and no setting enables it.